Claude Haiku 5.5 is the current model in Anthropic's Haiku line and the successor to Claude Haiku 4.5. It is built to be fast and inexpensive, which suits work that arrives in high volume or must return quickly. Typical jobs include classification, routing, extraction and sub-agent tasks. The model has a 1M context window and can produce up to 128K tokens of output.